**The "payment in full" check**

Cashing a check marked "payment in full" can end a disputed debt. That example illustrates accord and satisfaction, one of two hazards screened for before a demand letter is written: the demand might unintentionally satisfy, or appear to accept, a separate claim. The other hazard is wording that the counterparty could later portray as admitting a fact or liability. Both the screening and the example come from the final strategic question of `/demand-intake`, a litigation-legal skill in Anthropic's claude-for-legal repository.